`limited` environments in Claude Managed Agents (beta) come with three networking settings, and each opens something different to code in the sandbox:

- `allowed_hosts` opens the hosts you list, for any request, with Go's module services as the exception.
- `allow_package_managers` opens the package manager hosts.
- `allow_mcp_servers` opens no host at all, because Managed Agents makes MCP connections from Anthropic's servers.

On Amazon Bedrock, some Managed Agents security settings are unavailable or have other defaults, so check the differences there first.